To write captions for a travel blog, a developer's job downloads every hosted photo, encodes it as text and sends the result to Claude. The photos already have web addresses, so the download step feels like wasted work.

A URL image block in the Claude Messages API removes it. An image block is a piece of a user message, and its `source` can be an object with `"type": "url"` and a `url` field holding the address. The caller then has no file to read and nothing to base64-encode. In the Python SDK the caption request looks like this:

```python
import anthropic

client = anthropic.Anthropic()
response = client.messages.create(
    model="claude-opus-5-6",
    max_tokens=16000,
    messages=[{
        "role": "user",
        "content": [
            {"type": "image",
             "source": {"type": "url", "url": "https://example.com/image.png"}},
            {"type": "text", "text": "Describe this image"}
        ]
    }]
)
```